# Listing the members of an organization with the Claude API

An organization's membership can be read through the Claude API with the List Users endpoint, `GET /v1/organizations/users`. One request returns one page of members, together with the information needed to fetch neighboring pages.

The simplest call sends an API key as a Bearer token and includes the `anthropic-version` header, which is optional:

```bash
curl https://api.anthropic.com/v1/organizations/users \
    -H 'anthropic-version: 2026-10-21' \
    -H "Authorization: Bearer $ANTHROPIC_API_KEY"
```

No query parameter is required. The endpoint accepts five optional ones: `after_id` and `before_id` move between pages, `limit` sets the page size, and `email` and `roles[]` narrow the results.

The response is a JSON object with four top-level fields. The array `data` holds the members, `has_more` is a boolean, and `first_id` and `last_id` are each a string or null.

Every entry in `data` is an `OrganizationUser` object, which describes one member:

```json
{
  "id": "user_01WxYzAbCdEfGhJkMnPqRsTu",
  "added_at": "2024-10-30T23:58:27.427722Z",
  "email": "user@example.com",
  "name": "Jane Doe",
  "role": "admin",
  "type": "user"
}
```

The `type` field names the kind of object and is always `"user"` here. The `id` identifies the user, `email` and `name` describe the person, and `role` is the user's role in the organization. The `added_at` value is an RFC 3339 datetime string that records when the user joined the organization; in this example Jane Doe joined on October 30, 2024.